A data analyst at a furniture retailer is building a weekly dashboard of customer phone calls and text messages, and he notices that each record type seems to come with two permission names instead of one.

Both names are real entries. The granular scopes reference in the Zoom plugin for Claude (repository `anthropics/knowledge-work-plugins`) lists two OAuth scopes, the permission strings an app requests, for each of two Zoom Contact Center log endpoints. One ends in `:admin` and the other in `:master`:

```
contact_center:read:voice_call_log:admin
contact_center:read:voice_call_log:master
contact_center:read:sms_log:admin
contact_center:read:sms_log:master
```

The `voice_call_log` pair belongs to "List voice call logs" and the `sms_log` pair belongs to "List SMS logs". Within the Logs table, these two endpoints are the only ones with a `:master` entry; the message history endpoints appear with `:admin` scopes alone.